Marisol volunteers as the tech person for a community choir. She has wired up a small app that signs members into Zoom, and the sign-in step now fails with a four-digit number she doesn't recognize. She wants a list that says what each number means and what to try.

The Zoom plugin has one. It is a partner-built Claude plugin for planning, building and debugging Zoom integrations, kept in the anthropics/knowledge-work-plugins GitHub repository. Its oauth skill contains a reference file, `partner-built/zoom-plugin/skills/oauth/references/oauth-errors.md`, covering OAuth, the authorization step an app goes through to get Zoom access tokens. A table gives each error code with its message, possible cause and recommended mitigation, and a shorter "Common Issues Quick Reference" pairs symptoms with what to check. The file credits Zoom's OAuth developer documentation at https://developers.zoom.us/docs/integrations/oauth/.